**Entering 0.60 for a 60% success rate**

A 60% success rate is entered as 0.60 when a user sizes a trial whose primary endpoint is binary, meaning a proportion, success rate or response rate. Two such values on the 0 to 1 scale are requested, one expected for the control group and one expected for the treatment group. The user also states whether the design is superiority (better than control) or non-inferiority (not worse than control). Claude collects these answers under Step 4 of the clinical-trial-protocol skill in Anthropic's life-sciences repository.